Self-chat, in the iMessage channel plugin for Claude Code, means texting yourself from any device signed into your Apple ID. It always bypasses the access gate, the check that decides which senders reach the assistant. Because of this, a user who wants nobody else to reach the assistant has nothing to change: the default `allowlist` policy with an empty list is the correct configuration.